To cope with failures, a real-estate listing writer on the Claude API has a home-made fallback: try `claude-opus-4-20250514`, and if that errors, retry with `claude-sonnet-4-20250514`. Since mid-June 2026, both attempts have failed on every listing.

The fallback can't help because the two models left on the same day. Anthropic deprecated Claude Opus 4 and Claude Sonnet 4 on April 14, 2026 and retired both on the Claude API on June 15, 2026. Requests to a retired model fail, with the Messages API returning a 404 `not_found_error`.

Each model has its own recommended replacement:

| Retired model | Recommended replacement |
| --- | --- |
| `claude-opus-4-20250514` | `claude-opus-4-8` |
| `claude-sonnet-4-20250514` | `claude-sonnet-5-5` |

The developer updates both IDs and tests the new pair on sample listings.